**My Anthropic profile came from `ant auth login` and has now expired. Can I renew it from inside Claude Code?**

Yes. Claude Code can renew an Anthropic credential profile that was written by the Claude Platform CLI's `ant auth login` or by the keyless Console sign-in, which is signing in without an API key. On a machine that offers the keyless sign-in:

1. Run `/login`.
2. Choose the Anthropic Console account.
3. Select **Sign in with your Console account**.

Claude Code then replaces the expired credential in that profile. If your organization turned off sign-ins without an API key, switch to an API key instead. These steps don't renew a profile that some other tool created; that profile needs a new sign-in through the tool that made it.